# Pairing session: "Why not match on the subject?"

Tomás and Mei were reading the federation rule in their Anthropic Terraform configuration, which lets GitHub Actions workflows call the Claude API.

```hcl
resource "anthropic_federation_rule" "deploy" {
  name      = "research-deploy"
  issuer_id = anthropic_federation_issuer.github.id
  match = {
    claims = {
      repository_id       = var.github_repository_id
      repository_owner_id = var.github_repository_owner_id
      ref                 = "refs/heads/main"
      event_name          = "push"
    }
  }
  oauth_scope = "workspace:developer"
  target = {
    service_account = { service_account_id = anthropic_service_account.ci.id }
  }
  workspace_id = anthropic_workspace.research.id
}
```

**Tomás:** I expected a match on the token's subject.

**Mei:** GitHub Actions writes the subject in more than one format, so the rule checks claims. These four mean a push to `main` in one repository.

**Tomás:** Where do the two IDs come from?

**Mei:** Run `gh api repos/example-org/research-agents --jq '.id, .owner.id'` with your repository's full name. The repository's ID prints first and the owner's second. They are numeric, but the variables are strings.

**Tomás:** And when a run matches?

**Mei:** It trades its OIDC token for a short-lived access token that acts as the service account in the workspace. The workflow authenticates with this rule, so we output the rule's `id`.

**Tomás:** So the account holds the permissions.

**Mei:** Not by itself. It is only an identity. Workspace memberships and the rules targeting it decide what it can do.

**Tomás:** Then I set the federation environment variables and run `terraform apply`?

**Mei:** That fails on GitHub Actions. Apply connects twice, for the plan and for the apply, and by default the API takes a GitHub Actions identity token one time only. Use a federation profile, which saves the access token for the second connection.